`CLAUDE_CODE_MAX_SUBAGENT_SPAWN_DEPTH` is the environment variable that sets how many layers of subagents Claude Code allows below the main conversation, replacing the default of three. This entry in `settings.json` caps nesting at two layers:

```json
{
  "env": {
    "CLAUDE_CODE_MAX_SUBAGENT_SPAWN_DEPTH": "2"
  }
}
```

At `2`, your subagents can hand work to a second layer of subagents, and that second layer can't use the `Agent` tool to delegate any further. A value of `1` stops your subagents from delegating with the `Agent` tool at all.